Clearing a stored value through the Claude API is often done by sending `null` for a nullable field, and a Rust program can trigger that from a `None`. In Anthropic's beta Rust SDK, call `.or_null()` on the `Option` before passing it to the field's setter. If `None` should mean that the field is simply not sent, call `.or_unset()` instead. Neither method is available until the file has `use anthropic::OptionExt;`.